Which value goes into a Zoom Contact Center channel item depends on the kind of flow being built. Scheduled callback flows and campaign flows take `apiKey`, whereas chat, video and ZVA take `entryId`. The item is built before the integration gets its service or client instance. This split is stated by the Zoom plugin's Contact Center reference skill for Claude, `build-zoom-contact-center-app`, in anthropics/knowledge-work-plugins.